Yuki's notes on her university's Claude Enterprise rollout are scattered across emails and sticky notes, and she has a kickoff meeting to lead. The Claude Academy course "Deploying Claude Enterprise with Confidence" offers a work-along companion for this. It is a rollout plan, downloadable as an editable Word file or a fillable PDF, with one section per lesson grouped under the five decisions: Structure & Identity, Access, Governance, Spend and Visibility. At the end of each lesson, Yuki records either her decision or the context she will take to that decision's owner. The Lesson 1 section holds her rollout objective. She can walk stakeholders through the filled-in document at kickoff and return to it as the rollout moves.